Marisol, a freelance grant writer, moved her saved context from another AI service into Claude. Afterward Claude knew her clients and her preferred proposal format, but it seemed to have no record of her dog's name or her weekend hiking trips, both of which were in the pasted text.

She uses the legacy memory experience, the version that shows Memory in Settings > Capabilities, or a Generate memory from chat history setting in the updated Settings layout. What she saw follows from the design. Claude's memory concentrates on work-related topics so that Claude is a more effective collaborator, and it may not retain imported personal details that have nothing to do with work. If one of those details matters, Marisol can add it as an edit through Settings > Your Claude by selecting "Open" or "Manage" next to Claude's memory.